**Can I use the GitHub allowed-accounts setting in Claude to keep developers' Claude Code cloud sessions away from certain repos?**

Don't count on it for that. **Only allowed accounts can be linked**, on the Git providers page for Team and Enterprise plans, governs which GitHub accounts get linked to your Claude organization. A link lets Claude act on that account's repositories as the Claude GitHub App, for features such as Code Review and Claude Tag.

Members' own cloud sessions take another path. Members can still connect GitHub to Claude while the setting is on, and those sessions use each member's own GitHub access. The allowed list therefore isn't a dependable limit on which repositories those sessions reach.